**Visibility in a Claude Enterprise rollout**

An organization that deploys Claude Enterprise needs a way to check whether its configuration is working and to answer questions after the fact with evidence. Which members touched a particular account? What did Claude produce in a sensitive conversation? How long is that conversation kept? Three pieces, together called visibility, supply the answers.

*The Compliance API* holds conversation content along with audit log events. It carries activity feed events, chat data, and file content, so it can show what was said and what was shared, beyond who logged in when. Whether it satisfies a specific legal or regulatory requirement is a decision for the organization's legal and compliance owners.

*OpenTelemetry* describes how the Claude surfaces are running. Its export sends operational telemetry to the organization's observability stack: usage patterns, performance, and on some surfaces conversation content. This piece is optional and complements the Compliance API, which remains the record to rely on for content.

*Retention* is how long conversation content is kept before deletion. Under the default, content stays indefinitely until the organization or its members delete it. A custom window deletes content automatically on the organization's schedule. The shortest custom window is 30 days, and the setting has no zero-retention option. Data reached through the Compliance API has a separate retention model of its own.

Timing matters because after-the-fact answers can only come from records that were already being kept. Visibility should therefore be in place before members get access. If recording is turned on later, the stretch between first access and that day has no content record behind it.